A recruiter at a software startup has two candidates waiting on answers. One asks what the share grant could be worth and when it becomes theirs. The other, who will work part time, wants to know the pay per hour. The recruiter would like to handle the arithmetic in the Claude conversation where she is preparing the offers.

The Ravio MCP, Ravio's connection between Claude and its compensation data, lists three calculation tools:

```
calculate_equity_upside
calculate_hourly_pay
calculate_vesting_schedule
```

By name, `calculate_equity_upside` and `calculate_vesting_schedule` match the first candidate's two questions, and `calculate_hourly_pay` matches the second candidate's. Recruiter is one of the four roles that qualify for the Ravio MCP, along with Admin, HR and Market Analyst, and the role must be held on a paid Ravio plan.